**Storing an OAuth access token for an MCP server in a vault**

When an MCP (Model Context Protocol) server authenticates with OAuth, a vault credential has to record both the token and the server it is for. The token, which must be free of control characters (pattern `^[^\x00-\x1f\x7f]*$`) and between 1 and 8192 characters, goes in `access_token`. The server's address, between 1 and 2047 characters, goes in `mcp_server_url`. Both are mandatory in the `auth` object sent to the beta Claude API endpoint `POST /v1/vaults/{vault_id}/credentials` with `type` set to `"mcp_oauth"`.